A graduate student cleaning up her lab's analysis scripts asks her coding assistant one small question at a time and keeps switching windows to see whether it has finished. Both habits eat her afternoon.

For Claude Opus 4.7 in Claude Code, Anthropic advises reducing the number of required user interactions, because every user turn adds reasoning overhead. Its method is to batch questions and give the model the context it needs to keep moving. The student could gather her five questions into one message along with the background they depend on, instead of sending five separate turns.

The window-switching has its own fix. Anthropic suggests setting up notifications for completed tasks by asking Claude to play a sound when it is done. Claude can then create its own hook-based notifications, so she hears when the work is complete rather than watching for it.